# Test plan: backfilling a tag for users on an older Claude Code version

**Scenario.** Release 2.0.0 of the Claude Code plugin `deploy-helper` sets an `engines` range, its supported Claude Code versions, that excludes some users. Release 1.4.0 supports them but was never tagged. Once it is tagged, those users can receive it by installing from the marketplace or by updating from a lower version, as long as they run Claude Code v2.1.323 or later. The plan covers `github`, `url`, `git-subdir`, and relative-path sources.

**Preparation**

1. In the repository that hosts the plugin, check out the commit of release 1.4.0, where `plugin.json` sets that `version`.
2. From the plugin directory, create the tag and send it to `origin`:

```bash
claude plugin tag --push
```

**Test environment**

- Choose a Claude Code version that is v2.1.323 or later, supported by 1.4.0, and unsupported by 2.0.0.
- Start with `deploy-helper` not installed.
- If the machine has no GitHub SSH key, and the source is written as `owner/repo` or is a relative path in a marketplace added in that form, set `CLAUDE_CODE_PLUGIN_PREFER_HTTPS=1`. Tags are then looked up over HTTPS. Real users without a key need the same instruction.

**Run**

Add the marketplace from its git host, then install:

```bash
claude plugin marketplace add your-org/your-marketplace
claude plugin install deploy-helper@your-marketplace
```

**Pass condition.** The output contains text along the lines of `Installed 1.4.0, the newest that works on your version`.